**Claude is working in a repository you didn't mean**

If Claude begins a Slack task in the wrong codebase, open a new thread whose first message identifies the right one, for example "in `acme/data-pipeline`, fix the failing import." Stating the repository up front is both the fix and the prevention. The mistake happens because Claude Tag, given a request with no repository named, picks one on its own from the repositories granted to the channel.